Who on your team can carry out the Anthropic side of an Amazon S3 setup for Enterprise Frontier Safeguards (EFS, beta) customer-owned storage? For requests sent to the Admin API, it takes an account holding the admin role, authenticating with an access token scoped `org:admin`. For the work in the Claude Console, namely obtaining the setup file and connecting the bucket, the person has to be an Organization Admin.